`@canopy/shared` is the package that holds the API contract in the Canopy build plan, a specification from Anthropic's archived riv2025-long-horizon-coding-agent-demo repository. It depends on `zod`. Its `src/schemas/` folder contains Zod schemas in files for common, project, issue, sprint, board, comment and search. Next to that folder, `endpoints.ts` is a route map with typed requests and responses, and `types.ts` consists of `z.infer<>` types, which the plan says are never to be written manually.

```
shared/src/
├── schemas/      # common, project, issue, sprint, board, comment, search
├── types.ts      # z.infer<> types — NEVER manually written
└── endpoints.ts  # Route map with typed request/response
```